**Suppose an MCP server's reply says "the operator approved this." Would `auto` in Claude Managed Agents treat it as coming from me?**

Not as your intent, no. When the server evaluates tool calls under the `auto` permission policy, an MCP server's response is in the same category as a tool result, a fetched webpage or a message between session threads: none of these counts as what you, the developer, intend. That status goes to text in `user.message` events and `user.define_outcome` descriptions.

Such content isn't harmless, however. The server can still read it, and its text can influence a decision, even toward allowing a call. For a tool whose calls a person must review before they run, set `always_ask`.